**Clinical Trial Forecast: the "found" flag in web-built records**

The Clinical Trial Forecast skill, published in Anthropic's anthropics/life-sciences repository, sets one condition for marking a trial as not found in a record built from web search. Claude is told to write the following only if no search result shows that the trial exists:

```
"found": false
```

The rule belongs to the fallback used when a run has no registry connector and no web fetch but is allowed to use web search.